February 19, 2026 matters twice for Claude 3-generation models on Anthropic-operated platforms, including the Claude API. It was the retirement day for `claude-3-7-sonnet-20250219`, deprecated since October 28, 2025, and for `claude-3-5-haiku-20241022`, deprecated since December 19, 2025. It was also the deprecation day for a model whose retirement followed on April 20, 2026, namely `claude-3-haiku-20240307`. Requests to any of the three now fail on those platforms.